**Giving each async tool call a single final result**

To keep a Claude Messages API conversation on a model that doesn't support async tools, its tool calls each need just one final result. Begin by making sure that no call is still running: wait for the final result, or end the call yourself. Next, in `messages`, write a final result where the call's first result stood. Include the output that Claude should keep and omit any wording about the call running. These edits open the procedure known as turning async calls into ordinary calls.